The `--documents` mode of the `/chronology` skill in Anthropic's claude-for-legal repository (litigation-legal plugin) extends the context Claude loads with production-side material. If a connector to an eDiscovery platform is available, namely Everlaw, Relativity, DISCO or Aurora, Claude is told to read that platform's metadata by custodian and date range. Should the user point at a Bates-range manifest or a production index, Claude reads that as well. Each item is conditional: the first on a connector being available, the second on the user identifying the file.